**Doesn't the sync repair things? My custom tool overwrote a file from a `read_only` memory store in a self-hosted Claude Managed Agents sandbox, and I expected it to snap back.**

The worker doesn't restore a locally changed file on its own. For as long as it serves that session, later tool calls read the version your custom tool wrote to the local copy under `/mnt/memory/`.

One event replaces it: if that same file gets a new version in the memory store during that time, the worker's next sync overwrites the local file with the new version.

The hosted store doesn't receive your tool's edit. In Managed Agents (beta), the worker uploads nothing from the directory of a store attached with `read_only` access.